**Troubleshooting: 400 error when creating a deployment on Claude Platform on AWS**

*Symptom.* A request to create a Claude Managed Agents scheduled deployment (the beta feature that starts agent sessions on a cron schedule) returns a 400 error on Claude Platform on AWS.

*Cause to check first.* The agent may lack `execution_identity`. On this platform, every run creates its session as an IAM role from your AWS account, and that field on the agent names the role. A deployment request for an agent without it is rejected with a 400.

*Fix.* The role cannot be added to an existing agent, because it can be set only at creation time, and the Claude Console cannot set it. Create another agent with `execution_identity` set to this value, using your own role ARN, then deploy the new agent:

```json
{"type": "aws_role", "role_arn": "arn:aws:iam::123456789012:role/example-role"}
```

*IAM settings to verify.*

- The IAM principal that sets the role on the agent must hold `iam:PassRole` on that role. No managed policy includes this permission, so attaching one does not supply it.
- The role must live in the same AWS account.
- The role's trust policy must let the service principal `aws-external-anthropic.amazonaws.com` call `sts:AssumeRole` and `sts:SetSourceIdentity`.
- The role's own permissions must allow `aws-external-anthropic:CreateSession`, `sts:GetWebIdentityToken` and `sts:TagGetWebIdentityToken`.